**Recently blocked** is a tab of the `/permissions` dialog in Claude Code's terminal interface. It lets you approve an action stopped by auto mode, the mode in which a classifier checks tool calls. The steps are:

1. Run `/permissions` in the session and select **Recently blocked**.
2. Highlight the action's row and read its command or input below the list.
3. Press `r` to approve the action and let Claude retry it.
4. Press `Esc` to close the dialog, which applies the approval.